# Retrospective: the demo that lost its Claude API key overnight

**What happened.** On Monday, Tomás created a Developer API key in the Claude Console. This is the secret that lets code call Claude through the Claude API. He pasted it straight into his terminal:

```bash
export ANTHROPIC_API_KEY="sk-ant-..."
```

His SDK script and his CLI commands both worked without further setup, because each reads `ANTHROPIC_API_KEY` automatically. He closed the terminal at the end of the day. On Tuesday he opened a fresh shell, and the variable was no longer set.

**First cause: the export was temporary.** The `export` command sets the key for the current shell session only. Making the variable available in every new shell, or setting it on Windows, is a separate setup step, and Tomás had not done it.

**Second cause: no stored copy.** He returned to the Console to look the key up, but the Console reveals the full key just once. He had saved it nowhere. A lost key has one fix, which is to create a new key.

**A third finding.** While replacing the key, Tomás noticed that he had chosen an **Expires** value on Monday that was too short for the demo schedule. That setting controls how long a key lasts and cannot be changed after creation, so even a recovered key could not have been extended.

**What he did.**

1. Created a new Developer API key with an **Expires** value that covered the schedule.
2. Copied the key into the team's secrets manager while it was still on screen.
3. Exported `ANTHROPIC_API_KEY` again in the new shell so the SDK and CLI could read it.